The gateway's logs are where an administrator verifies a 1M context window setup for Claude Desktop on an LLM gateway. The check starts from a new session that uses the 1M window, and the logs should show requests above 200K input tokens succeeding. Where `supports1m` is used, or the model is marked as supporting 1M tokens in the gateway's model list, the logs should also show requests carrying the `context-1m-2025-08-07` value in the `anthropic-beta` header.